To locate videos that show a product early, a Meta advertiser can type "Find every video where the product appears in the first 3 seconds." To compare hooks by cost per acquisition (CPA), the suggested wording is "Which hooks drove the lowest CPA in the last 30 days?" Account actions follow the same pattern, as in "Pause the ad sets with CPA above $40" and "Build a prospecting campaign with these three creatives." All four are examples from the Claude marketplace page for Extuitive's Lena.